# How to check plugins and design commands in Claude Code 2.1.349

Claude Code settings list active plugins under `enabledPlugins`, and a project can declare additional plugin marketplaces under `extraKnownMarketplaces`. The December 16, 2026 release, version 2.1.349, reduced what Claude Code loaded or downloaded on its own. These steps bring a setup back in line.

1. **Handle plugins that the project enables.** Interactive sessions stopped loading uninstalled plugins from a project's `enabledPlugins` when that project's `extraKnownMarketplaces` were set up. Install those plugins, or run this inside the session:

   ```
   /reload-plugins
   ```

2. **Handle plugins that you enable yourself.** Startup stopped downloading a plugin from your own `enabledPlugins` in two situations: when only the project declared the plugin's marketplace, and when the project set custom environment variables. In either case, install the plugin with the `claude plugin install` command.

3. **Decide whether to keep the new built-in plugin.** The release added Claude Platform, a plugin that searches the Claude API docs as you build. It was offered on the Pro, Max and Ultra plans, in interactive terminal sessions. If you do not want it, open `/plugin` and turn it off there.

4. **Remove retired design commands from your notes and habits.** Standalone Claude Design had closed, so 2.1.349 dropped `/design-login`, `/design consent` and `/design revoke`. The `/design-sync` command remained, but it was changed to publish only to Design System artifacts.

If you are unsure whether these steps apply, `claude --version` shows the version you have installed.